To give an embedded Zoom SDK page camera, microphone and display-capture access inside a sandboxed iframe, two attributes do the work: `allow="camera; microphone; display-capture"` and `sandbox="allow-scripts allow-same-origin allow-forms"`. The example points `src` at `https://your-zoom-app.com/meeting`. This short setup appears under the heading "iframe Configuration" in Web SDK Embedding, a guide in the partner-built Zoom plugin for Claude.